One registration per MCP server or database is what gives Claude a route to it under the Palo Alto Networks approach to agent access. A security team does the registering in Idira, choosing entries from a curated catalog that Idira provides or adding ones from the organization's own environment. Claude's access then runs through the Idira Identity Broker, the governed path of the Idira Secure AI Agents plugin.